Whether Enterprise Frontier Safeguards (EFS) was declined for a customer or withdrawn from them, the platform handles that customer as one without EFS from then on. Repeating the eligibility mark on the user profile has no effect on the outcome. A platform recognizes this state by retrieving the profile with `GET /v1/user_profiles/{id}` and finding that `programs.efs.status` is `rejected`.